Greta writes a newsletter about trading software, and a reader has asked her what Claude has to work with when it turns a plain description into trading rules for Hyperliquid. She wants to quote the exact tool names.

The product in question is Keel, a Claude marketplace plugin for systematic strategies on Hyperliquid crypto perpetual futures (perps). Keel's listing says that Claude builds a described strategy from Keel's strategy components, and two groups of tool names match those words. Four are strategy tools:

```
keel_strategy_compose
keel_strategy_diff
keel_strategy_fork
keel_strategy_get
```

Three are component tools:

```
keel_components_search
keel_components_detail_batch
keel_components_compose_help
```

Greta can tell her reader that a user of Keel in Claude builds and edits strategies by describing them. She can add that Keel measures what the user designs and gives no investment advice or recommendations.